**Keeping the bucket and key while ending access with CloudFormation**

Your Amazon S3 bucket and its key both survive when you end Anthropic's access through CloudFormation, but you can't reverse the step by redeploying the template. To use the bucket for a workspace later, speak with your Anthropic account team before selecting it. The step itself, which comes last when retiring an Enterprise Frontier Safeguards (beta) bucket on Claude Platform, is deleting the stack named in your deploy command: `anthropic-storage-<RoleDigest>`, or `anthropic-storage-<organization ID>` if your role names are fixed.